**Opening a Claude Tag Bundle to every host**

Permitting requests regardless of host takes an allow entry (a domain entry that lets matching requests through) whose host list holds one item, `*`. Adding a second host beside it isn't permitted, and neither is putting it in a block entry. Read "Allow all hosts" in the Claude Tag documentation before creating such an entry. A top-level-domain wildcard like `*.com` is no halfway option, because the Claude Tag API (beta, Claude Enterprise organizations only) rejects it, just as it rejects dotless names like `localhost`.